Claude Sonnet 5.5, Claude Sonnet 5 and Claude Sonnet 4.6 are older Sonnet models on Claude Platform, and all three have a 1M-token context window with a 128K-token max output. Base pricing per MTok (million tokens) is $2 input and $10 output for Claude Sonnet 5.5 and Claude Sonnet 5, and $3 input and $15 output for Claude Sonnet 4.6. Claude Haiku 4.5, an older Haiku model, costs $1 input and $5 output, with smaller limits: a 200K-token context window and a 64K-token max output.